Priya, a platform engineer, is writing a script that registers her company's tracing collector with Anthropic, and she needs to know what to save from the reply. The Claude API call for this is `POST /v1/organizations/telemetry_destinations`, which registers an OpenTelemetry destination for the organization.

The response is a `TelemetryDestination` object. Its `type` is always `"telemetry_destination"`, and its `id` is unique, in the form `tdst_...`. That ID is what identifies the destination, so her script stores it.

The remaining fields are `created_at`, `updated_at`, `delivery_health`, `display_name`, `endpoint_url`, `header_names`, `state`, `traces` and `workspaces`. Priya's parser has to accept a null `display_name`, which comes back when no name was set, as in this request:

```bash
curl https://api.anthropic.com/v1/organizations/telemetry_destinations \
    -H 'Content-Type: application/json' \
    -H 'anthropic-version: 2026-10-21' \
    -H "Authorization: Bearer $ANTHROPIC_API_KEY" \
    -d '{
          "endpoint_url": "https://gateway.example.com",
          "workspaces": {
            "type": "all"
          }
        }'
```